A platform team's Claude Code plugin has grown to cover frontend, database and release work, and a mobile developer named Aisha complains that she pays tokens in each session for parts she never touches. The cost she means is the always-on cost: the tokens from component names, `description` and `when_to_use` frontmatter that are added wherever the plugin is enabled.

What can be done depends on who acts. The maintainers have two fixes. They can shorten skill and agent descriptions, or split the large plugin so that users install only the components they need. A shortened skill description can stop the skill from triggering, so they should check triggering afterwards with a `tool_used: Skill` grader in their eval suite.

Aisha, who only uses the plugin, can disable or uninstall it; those are her only options.